Tool names and descriptions are what Claude models supported by the MCP connector (beta), such as `claude-opus-5-6`, use to choose among many available tools. This matters when a Messages API request connects several Model Context Protocol (MCP) servers and exposes a large number of tools at once. Descriptions that are clear and specific make the selection more accurate.